Developers who work in Microsoft Foundry and want to write a custom agent loop around Claude need direct prompting access to a model. Foundry provides that access for every Claude model, which matches the coverage on the Claude API itself. The feature to use for this work on Microsoft Foundry is the Messages API.